**Q: How do I tell a PIN problem from a session limit problem using the Zoom Cobrowse error number?**

The zoom-cobrowse-sdk skill in the partner-built Zoom plugin sorts Zoom Cobrowse SDK session error codes by cause:

- Session start/join failures: 1001, 1011 and 1016
- Session limit errors: 1002, 1004, 1012, 1013 and 1015
- PIN code errors: 1006, 1008, 1009 and 1010

The skill gives names for several of these. Code 1001 is `SESSION_START_FAILED`. Code 1012 is `SESSION_CUSTOMER_COUNT_LIMIT`, tied to the limit of 1 customer per session, and 1013 is `SESSION_AGENT_COUNT_LIMIT`, tied to the limit of 5 agents per session. Code 1008, `SESSION_PIN_INVALID_FORMAT`, corresponds to the maximum PIN length of 10 characters. Lookups and solutions are in `troubleshooting/error-codes.md`.